**Q: Two things I'd like typed settings for: hard-blocking hosts that aren't on my sandbox allowlist, and capping workflow size. Are both available?**

Version 0.3.219 of the Claude Agent SDK for TypeScript added a setting for each topic to the SDK settings types, but only one is a hard rule.

- `sandbox.network.strictAllowlist` deterministically denies non-allowlisted hosts in sandboxed commands. This is the hard block you want, and its scope is sandboxed commands.
- `workflowSizeGuideline` sets the advisory dynamic-workflow size guideline. It is advisory, so don't treat it as an enforced cap.

Both names are in the settings types from 0.3.219 onward.